**Forecast warning in `bid-comparability.md`**

The bid-comparability reference of the supplier-quote-request skill in the Claude for Manufacturing plugin gives buyers this warning: "Never inflate the forecast to get a better price." An inflated forecast yields a price that the supplier cannot hold. The renegotiation then comes at the worst possible moment, which the reference says is usually once the alternate source has already been qualified and the leverage has moved.